**Tracking new users versus subscribing to their video (Zoom Video SDK, Windows)**

Noticing that a user has joined and subscribing to that user's video are separate jobs in the Zoom Video SDK for Windows, handled in different `IZoomVideoSDKDelegate` callbacks. New users are tracked in `onUserJoin`, and the Zoom plugin's delegate reference adds "but don't subscribe video here!" The video subscription belongs in `onUserVideoStatusChanged`.

```cpp
void onUserJoin(IZoomVideoSDKUserHelper* helper,
                IVideoSDKVector<IZoomVideoSDKUser*>* userList) override {
    // Called when users join session
}

void onUserVideoStatusChanged(IZoomVideoSDKVideoHelper* helper,
                              IVideoSDKVector<IZoomVideoSDKUser*>* userList) override {
    // IMPORTANT: Subscribe to video here, not in onUserJoin
}
```